**A 409 when creating a Claude API federation rule**

Two federation rules in one organization cannot share an identifier slug, so the Claude API answers a Create Federation Rule request with status 409 when the slug is a duplicate. Pick another value that sticks to lowercase letters, digits and hyphens, with at least 1 and no more than 255 characters. The value `prod-deploy-pipeline` has the right form. This slug is the rule's `name` field.